An esports match-recap generator is still unpublished when a team manager hears about it and asks for early access. The developer sends a link to connect the team's Claude organization. The manager gets nowhere, clicks the button back to the app and lands on a failure screen.

A Claude Platform OAuth app (beta) that isn't live can't be linked by a person who is missing from its **Test users** list. When such a person clicks the button that returns to the app, linked billing delivers `error=access_denied` with the app's `state` value to the redirect URI. The accompanying `error_description`, `the user declined the request`, doesn't mean that the manager refused.

Either of two changes resolves it: add the manager as a test user, or publish the app. The retry then needs a new pushed authorization request.